Marisol runs IT for a small veterinary clinic group. She has built a bot that should answer staff questions in Zoom chat, and it works when she calls it from her own laptop, but no message from Zoom ever arrives. Her server sits on the office network and has no address that the outside world can use.

The Team Chat / Chatbot deployment guide in the partner-built Zoom plugin, part of Anthropic's knowledge-work-plugins GitHub repository, lists this under its basic requirements: "Your webhook endpoint must be reachable by Zoom (public HTTPS)." A webhook endpoint is the URL to which Zoom sends its calls. Since Zoom makes the request, an address visible only inside the office will not do.

Marisol needs to check two things: the endpoint must be public, and it must be served over HTTPS.